**Reading, labeling and renaming past sessions (Python Agent SDK)**

Retrieving a session's metadata in the Claude Agent SDK for Python became the job of `get_session_info()` in version 0.1.50, when `SDKSessionInfo` also gained `tag` and `created_at`. Tagging and renaming had come in version 0.1.49, as `tag_session()` (with Unicode sanitization) and `rename_session()`. Access to past session data went back further, to version 0.1.46, which introduced two top-level history functions named `list_sessions()` and `get_session_messages()`.